"Beneath", in the rules by which Anthropic Sandbox Runtime (srt) ranks filesystem lists such as `allowRead`, `allowWrite`, `denyRead` and `denyWrite` on Windows, is decided on paths as they resolve on disk. Links, junctions, 8.3 names and letter case therefore make no difference to whether one entry falls under another. A UNC path is the special case: it is compared as spelled, whatever its case.